**Trimming and adding in one Claude Tag request**

Consider a read-only repository list of 1,050 entries built in claude.ai. Reading it, resending it or cutting it to 1,020 all work through the API. Adding one repository works only if the same request drops at least 51 existing entries, so that the list sent holds no more than 1,000. Otherwise the response is `400` with `repository_limit_exceeded`. That rule is the 1,000-entry limit on Bundle repository updates in the Claude Tag API, which is in beta for Claude Enterprise organizations only.